**Who should be asked to connect an AI security server to Claude?**

Two conditions decide whether someone can set up verdict checks on prompts and tool calls. First, the organization has to be on Claude Enterprise, since Inference hooks are offered nowhere else. Second, the person needs a specific claude.ai permission that comes with just two roles. A team planning the rollout should assign the task to an **Owner** or the **Primary owner**, not to an **Admin**, who doesn't have it. The permission in question is `organization:manage`.